**Restoring permissions on Claude Code's temp directory**

Altered permissions on the private `claude-<uid>` temp directory, or a path component that denies search, cause Claude Code on macOS and Linux to reject the directory and exit with code 1. Two fixes work: set mode `0700` on the named directory with `chmod 0700`, or delete the directory, and then relaunch Claude Code. The stderr message for this situation says the temp directory `is not readable` and suggests those same two options.